This number schema passes through Claude structured outputs (JSON outputs or a strict tool) without an error, and its limit on decimals isn't enforced:

```json
{ "type": "number", "decimal_places": 2 }
```

Put the same keyword on an object, or beside `anyOf` or `$ref`, and the Claude API answers with a 400 error. Position has this effect on `example` and on seven Pydantic keywords: `decimal_places`, `max_digits`, `multiple_of`, `ge`, `gt`, `le`, and `lt`. Rules and limits on Claude 5.5 and earlier models differ in some respects.